Suppose several members of a Claude Enterprise organization were waiting on a directory connector, and afterward all of them are approved under one new `resolution_id`, with an Admin API key named in `resolved_by`. Any Connector Request Block on that connector is gone, and the response's `connector_id` points to the enabled Connector. This set of changes is the result of a successful call to the beta endpoint Approve Connector Request.